**Telling a deliberate close from a dropped Zoom connection**

Close code 1000 is how the example client separates intended shutdowns from drops. Both `disconnect()` and `refreshToken()` end the socket with it, which keeps the automatic reconnect from firing:

```javascript
disconnect() {
  this.stopPing();
  this.ws?.close(1000);
}
```

Every other code leads to a retry after a delay of `Math.min(1000 * Math.pow(2, reconnectAttempts), 30000)` milliseconds. The first wait is 1 second, later ones double, and none exceeds 30 seconds. That exponential backoff is implemented in `reconnect()` on `ZoomWebSocketClient`, the partner-built Zoom plugin's complete example in Anthropic's knowledge-work-plugins repository.